**Reach, Versions, and Directory funnel**

**Reach**, **Versions**, and **Directory funnel** are three groups of figures on a published plugin's **Usage** tab in the Claude directory developer portal. **Reach** reports installs, active accounts, and retention, and it breaks installs out by surface and by where the install came from, such as the **Discover** tab. **Versions** gives the share of accounts on each version. **Directory funnel** counts listing views, install clicks, and installs.